**Can the Claude Desktop SSH time-limit file live on a network share?**

*We'd like one central copy for all our Linux hosts. Some SSH logins also land in a container, so I'm unsure which `/etc` counts.*

A network share isn't allowed. `/etc/claude-desktop-ssh/settings.json`, the file that sets the no-connection time limit for Claude Desktop remote sessions on a Linux host, must be on the machine's own disk or in the container's image, and so must the folders above it.

Root must own the file and every folder above it. Other accounts must be able to read them but not write to them, as with mode `0644` on the file and `0755` on the folders. Where SSH logins start in a container, write the file in that container's own `/etc`. If a condition fails, remote servers start no new engines until root fixes the file.